A developer of a 3D rendering assistant gave Claude a home-made "check again later" tool to call while a render is in progress. She would rather use something that the platform defines.

Async tools on Claude Platform include a wait tool, on the models that support async tools. She declares it as an entry in the tools list of her Messages API requests, with type `wait_20261101`, name `wait`, and a `max_wait_seconds` field. In Python:

```python
MAX_WAIT_SECONDS = 600

wait_tool = {
    "type": "wait_20261101",
    "name": "wait",
    "max_wait_seconds": MAX_WAIT_SECONDS,
}
```

The value 600 is what Anthropic's async tool loop tutorial sets. Her code still has to answer the wait calls that Claude makes. Since the SDK's tool runner doesn't support async tools, she does so in a loop that calls the Messages API itself.